**Profile handling that got stricter, and broader, in PHP SDK v1**

Before v1, the Anthropic PHP SDK passed over a profile variable that pointed at something missing or invalid, and it used no on-disk profile unless an `active_config` file existed. Version 1, the release for Claude API version `2026-10-21`, changes both. Without that file, the profile called `default` serves as the active one, and with it, the named profile does. When the credential search reaches a bad `ANTHROPIC_PROFILE`, `new Client()` fails with `Anthropic\Core\Exceptions\AnthropicException`.